**Briefing: the fictional incident thread INC-2040 in Anthropic's On-Call Kit**

On-Call Kit is a reference implementation that Anthropic publishes in the GitHub repository `anthropics/oncall-kit`. Its README describes putting Claude in a team's incident channel: when an alert fires, Claude investigates and posts a first-pass diagnosis with a link behind every claim, a human decides what to do, and Claude then watches the fix land and writes down what was learned. The README also states that the repository is not maintained and is not accepting contributions.

Among the repository's files is `test-fixtures/corpus/threads/INC-2040.md`. It is written as a chat thread about an incident, but the incident never happened. The heading marks the file with the words "FICTIONAL — test fixture", meaning that the thread is made-up test material.

The thread covers one incident from start to finish. An alert fires, a responder picks it up and investigates, the responder names a root cause and a fix, and the incident is marked resolved.

Because the thread is invented, none of its contents should be taken as history. The responder it names, the date in its heading, the alert, the root cause and the time to recovery are all part of the fiction. Anyone who comes across INC-2040 while browsing the On-Call Kit repository is reading a fixture, not a record of an outage at Anthropic or at any other company.